**`id`-only entries in `predefined_agents`: when they pick up the latest version**

In the Anthropic Terraform provider, an entry in an agent's `predefined_agents` list can name another agent without a `version`:

```hcl
{ agent = { id = anthropic_beta_agent.researcher.id } }
```

Such an entry receives the agent's latest version at two moments: on its first apply, and whenever its position in the list changes, for example when an entry above it is added or removed. A new version of the named agent doesn't move it otherwise. The rule covers both the `subagents.enabled` and `workflows.enabled` lists.